**What exactly is Zoom Agentic Search? I came across the name on the Claude Marketplace.**

Zoom Agentic Search is an AI enterprise search product, powered by Claude, that has a listing on the Claude Marketplace. Its purpose is to give grounded answers, meaning answers based on a user's own conversations and enterprise knowledge, and to deliver them right within Claude. The listing's tagline reads: "Grounded answers from your conversations and enterprise knowledge, right within Claude." In practice, a person types a question in Claude and receives a synthesized response that draws on material such as meeting summaries, work conversations, documents and connected data sources.